Two friends, Sam and Elodie, run a small startup. Sam has sent a one-line fix to Anthropic's Rust library, all the tests pass, and Elodie has read it and found it fine. They ask whether so small a change can be merged without anyone else looking at it.

It cannot. In the Anthropic SDK for Rust, hosted at anthropics/anthropic-sdk-rust, the review rule reads: "All pull requests require review from at least one maintainer before merging." The rule covers every pull request, so Sam's single line is included. The reviewer has to be a maintainer, which Elodie is not, and passing tests do not replace that review.

One maintainer is the minimum. Sam's pull request to the Anthropic SDK for Rust can be merged only after at least one maintainer has reviewed it.